**Multiple-choice quiz: settings for rolling back self-hosted Claude Managed Agents**

**1. `ANTHROPIC_API_KEY` is set in the terminal that runs Compose commands. What happens?**
(a) Compose ignores it. (b) The server receives it and uses it for model calls.

Answer: (b). The same holds for `ANTHROPIC_BASE_URL` and `ANTHROPIC_AUTH_TOKEN`. Clear all three first:

```bash
unset ANTHROPIC_BASE_URL ANTHROPIC_API_KEY ANTHROPIC_AUTH_TOKEN
```

**2. A stack adds `docker-compose.egress.yml`. What belongs in `COMPOSE_FILE`?**
(a) Only the extra file. (b) Every file.

Answer: (b). The list includes `docker-compose.yml` and any `docker-compose.override.yml`, as in `export COMPOSE_FILE=docker-compose.yml:docker-compose.egress.yml`. A custom project name is exported separately as `COMPOSE_PROJECT_NAME`.

**3. Idle cleanup deletes a session's `/workspace` files after a set idle time. The old release's `.env` has no `CMA_SANDBOX_WORKSPACE_KEEP` line. What should the operator do?**
(a) Leave it. (b) Add `CMA_SANDBOX_WORKSPACE_KEEP=0`.

Answer: (b). A missing line means the default limit of 7 days, and the line is safe even on a release without idle cleanup. The new release's `.env` needs it too, after its existing value is written down.

**4. Both `.env` files say `0`, but the terminal also has a value for that variable. Which one applies?**
(a) The `.env` value. (b) The terminal value.

Answer: (b). Run `unset CMA_SANDBOX_WORKSPACE_KEEP` before the redeploy.

**5. On Kubernetes, which files get `dispatcher.retentionDays` changed to `0`?**
(a) Every values file. (b) Each old and new sandbox values file that already sets it.

Answer: (b). Record the values from the new files before changing them.